**The `anthropic::types::messages::batches` module (Rust)**

`anthropic::types::messages::batches` is the module of the Claude API Rust SDK that exports the types for the Message Batches API: `BatchCreateRequest`, `BatchCreateRequestParams`, `MessageBatchProcessingStatus` and `MessageBatchResult`. `StopReason`, which batch code uses to check why a message ended, is imported from the parent module, `anthropic::types::messages`.

```rust
use anthropic::types::messages::StopReason;
use anthropic::types::messages::batches::{
    BatchCreateRequest, BatchCreateRequestParams, MessageBatchProcessingStatus, MessageBatchResult,
};
```